**Ownership table: who writes, who decides and who executes in Claude tool use**

Tool use on Claude Platform, also known as function calling, links Claude to external tools and APIs. The functions on offer have one of two authors, the developer or Anthropic, and each call has one of two executors. A *client tool* call is run by the developer's application. A *server tool* call is run by Anthropic on its own infrastructure. Author and executor are separate questions, as the table shows.

| Tool | Defined by | Kind | Executed by |
|---|---|---|---|
| Your own function, such as `get_weather` | You | Client | Your application |
| `bash`, `text_editor` | Anthropic defines the schema | Client | Your application |
| `web_search`, `web_fetch`, `code_execution`, `tool_search` | Anthropic | Server | Anthropic's infrastructure |

The middle row is the one that teams misfile. Anthropic supplies the schema for `bash` and `text_editor`, yet a call to either still lands in your application, exactly as a call to a user-defined tool does.

The bottom row carries a condition. Ordinarily a server tool's results reach you with no execution work on your side. The exception arises when Claude calls the server tool in the same group of parallel tool calls as one of your client tools, so an application that offers both kinds should not assume that server results always arrive hands-off.

Owning the execution of client tools does not oblige you to write the surrounding plumbing. You can code the cycle yourself: send the request, run the function, return its output in a `tool_result` block. You can instead hand that cycle to the tool runner, with which the SDK runs your tools and passes their results back to Claude automatically. The tools remain client tools in both arrangements.